# Decision Guide: Building a lead-finder List from the Web

The lead-finder skill in Anthropic's Small Business plugin builds prospect lists for business owners. This guide follows its instructions to Claude for the case where Apollo, a data provider, is not connected.

**Apollo is missing. Should Claude stop?**
No. The skill holds that most owners in its segment have no data provider connected and never will. A skill that stalled at "I need Apollo connected to build a prospect list" would fail the majority of its audience.

**Where do the prospects come from instead?**
Public sources such as permit filings, association rosters and review sites supply them. Claude is to tell the owner to expect a shorter list than a data provider would give, in which every row was actually checked. According to the skill, web-sourced lists are often better per row, and Claude should say that plainly rather than apologize for the path.

**A company appears on an association roster. Does it go on the list?**
Not yet. Directories go stale, so Claude is to confirm first that the company still exists and still looks active. The check is quick. After three bounced calls in a row the owner abandons the list, however good rows 4 through 47 are, and only the first ten rows get a chance to earn trust.

**The company is active. What goes in its "Why now" field?**
This field gives the reason to call at this moment, and its content depends on what the research found.

- When there is a specific event, Claude records it with its origin: `Filed a permit for a 7th building on Mar 14 (county records)`.
- When there is none, the honest entry is `No specific trigger found — strong fit, cold approach`.

An absent signal is acceptable under the skill, while a fictional one is not.